To learn which configured plugins and skills loaded for @Claude, which failed and for what reason, the claude-tag-troubleshoot plugin looks at evidence inside the container. It examines the startup logs, the launch command and the mount directories, proceeding step by step. The skill that carries out this diagnostic is named `debug-plugins`, and it is part of Anthropic's anthropics/claude-tag-plugins repository.